# Theming MCP-app widgets

An MCP-app widget runs in an iframe that the host, such as Claude Desktop or claude.ai, places inside its own card chrome. Anthropic's `build-mcp-app` skill therefore has the widget paint a transparent background and borrow the host's CSS tokens, so it blends in under light and dark themes and across different hosts. The page also declares `<meta name="color-scheme" content="light dark" />`.

```css
:root {
  --ink:  var(--color-text-primary,   #0f1111);
  --sub:  var(--color-text-secondary, #5a6270);
  --line: var(--color-border-default, #e3e6ea);
}
html, body { background: transparent; color: var(--ink); }
:root.dark .thumb { mix-blend-mode: normal; } /* multiply → images vanish in dark */
```

Those tokens reach the document through `applyHostStyleVariables`, a function from the ext-apps bundle that writes the host's `--color-*`, `--font-*` and `--border-radius-*` values onto `:root`. The hex colors inside each `var()` are fallbacks for hosts that supply no tokens. The final rule exists because `mix-blend-mode: multiply` makes images disappear in dark mode.

Both the `dark` class and the tokens come from the host context, handled by one function:

```js
const { App, applyHostStyleVariables } = globalThis.ExtApps;

function applyHostContext(ctx) {
  document.documentElement.classList.toggle("dark", ctx?.theme === "dark");
  if (ctx?.styles?.variables) applyHostStyleVariables(ctx.styles.variables);
}
app.onhostcontextchanged = applyHostContext;
await app.connect();
applyHostContext(app.getHostContext());
```

The function sets the `dark` class on the root element when the context's theme is `"dark"` and applies style variables only when the context carries them. In the skill's pattern it is registered on `app.onhostcontextchanged` first, the app then connects, and the function is finally called once with the value from `app.getHostContext()`.